A portfolio manager at a small fund starts most mornings by pulling several reports just to answer a few simple questions about what the fund owns and what happened overnight. She keeps her accounts at Clear Street and would rather type the question and get the answer.

Clear Street Studio, a connector listed in the Claude marketplace, is meant for this. It links Claude to her Clear Street accounts so she can ask about her portfolio and activity in plain language instead of pulling reports. The listing names holdings, positions, orders, trades, and P&L (profit and loss), among other data. To use it, she selects "Add to Claude" on the listing and signs in with her Clear Street Studio login, which must have AI connector access enabled. She can then ask something like "What are my largest positions across all accounts today?"